**I learn best by reading real repos. Where can I see partner code that plugs into Claude's browser or computer toolsets?**

Three partners have code on GitHub for the toolsets in Anthropic's Python and TypeScript SDKs, which are in beta:

- **Browser Use quickstart:** repository `browser-use/browser-use`, folder `examples/integrations/toolsets-for-claude`
- **Browserbase toolset:** repository `browserbase/claude-cua-toolset`
- **E2B example:** repository `e2b-dev/e2b-cookbook`, folder `examples/anthropic-computer-use-orangehrm-js`

These partners publish drivers, the classes that operate a browser or desktop on Claude's behalf. Before running one against anything other than a throwaway browser, write a URL policy, since the SDK checks no URL without one. Also use a browser profile that's signed out of accounts whose data or actions you wouldn't hand to Claude.